Taking Claude from an idea to a production system, and turning it into faster processes and new products and services, calls for engineers with the highest level of AI fluency. Anthropic considers developing such people the difficult step, and it ranks talent among the most pressing issues in AI implementation. It also holds that a small, high-agency team with the right skills and access to Claude can transform a whole company. This reasoning is Anthropic's rationale for Claude Frontier Academy.